An engineering manager oversees two projects that will both use Claude through Microsoft's platform. One is an internal tool that has to sit with the rest of the company's Azure systems. The other is an experiment whose developers want every API feature they can get. She has to tell each team where to run.

Anthropic's guidance for Claude in Microsoft Foundry sorts them neatly. Choose "hosted on Azure" when running in your Azure environment matters, since it brings Azure authentication, billing, governance and a US data zone. Choose "hosted on Anthropic", previously the Foundry Preview, when you need the full set of API features or a model that is not yet available on Azure.

Following that guidance, the internal tool goes on hosted on Azure and the experiment on hosted on Anthropic.